To read a mouse tool call in the Claude Messages API, look at six fields. `name` gives the tool, `toolset_name: "computer"` gives its toolset, and `input` holds an object specific to that tool. `id` is a string of letters, digits, underscores and hyphens (`^[a-zA-Z0-9_-]+$`), `caller` is a `ToolUseCaller`, and `type` is `"tool_use"`, which is also its default. Every mouse tool use block in the `computer` toolset follows this layout, including `ComputerMouseMoveToolUseBlock` and `ComputerMiddleClickToolUseBlock`:

```
ComputerMiddleClickToolUseBlock object
  type: "tool_use"
  id: string
  caller: ToolUseCaller
  input: ComputerMiddleClickInput
  name: "middle_click"
  toolset_name: "computer"
```